Gateway device-code sign-in on third-party (3P) deployments was changed in Claude Desktop v1.34493.0 (2026-08-20) to refresh silently. The silent refresh depends on the gateway: it happens when the gateway also issues a refresh token. In that case the app stopped prompting the user to sign in again each time the access token expired.